**Q: One of the models our team depends on failed the Auto mode review test on Bedrock. What should I do if that's still the case when the deadline arrives?**

Turn off **Allow Auto mode**, whose configuration key is `autoModeEnabled`. That's the step to take in Claude Desktop on 3P with Amazon Bedrock if your provider doesn't review actions for a model that your users need by February 16, 2027. On that date Claude Code's built-in safety check ends, and it has been reviewing actions when the provider doesn't. From then on, an action that needs a review and gets none waits for a user's approval or doesn't run.

Turning the setting off removes Auto mode from both the Claude tab and the Code tab. The removal happens once each user quits and reopens Claude Desktop.